# Worked example: who pays when people message Claude Tag

Claude Tag is Claude in Slack for Team and Enterprise plans. Suppose three full members of one workspace use it, with direct messages (DMs) allowed.

**Priya tags Claude in a channel, then in a group DM.** Both kinds of work bill to the organization's usage balance. A spend limit caps how much of that balance Claude Tag can draw each month.

**Marcus, who has connected a Claude account, sends a one-to-one DM.** This is the exception. The usage bills to Marcus's own seat, like the rest of his claude.ai usage.

**Lena hasn't connected a Claude account and sends a one-to-one DM.** Because she isn't a Slack guest, the organization's balance covers her for a limited time. The coverage ends at whichever of these comes first:

- 7 days from her first such DM, or from starting the daily briefs Claude Tag offers her
- $50 of usage, or the default limit for channels if that is lower
- 50 sessions

If Lena runs only ten sessions and stays far below the dollar cap, the 7 days end her coverage. If the organization's default limit for channels is $20, her dollar cap is $20, not $50. Once any limit is reached, Claude Tag asks her to connect an account.

An admin won't find Lena's usage in the per-channel breakdown, but it does count toward the organization-wide limit. Any of three changes stops DMs like hers: turning off **Allow direct messages**, limiting **Who can tag Claude** to the organization, or switching Claude Tag off for the workspace.